Two complaints reach Dmitri after he shares his Claude Code add-on with a school district's IT staff. It points to a folder that exists only on his laptop, and it runs halfway before noticing bad input.

Both are covered by the best practices in plugin-features-reference.md, the command-development reference of Anthropic's plugin-dev plugin. First, plugin commands should use `${CLAUDE_PLUGIN_ROOT}` for all plugin-internal paths: scripts, templates, configuration and resources. The variable resolves to the plugin directory's absolute path, so it works across different installations:

```markdown
Template: @${CLAUDE_PLUGIN_ROOT}/templates/review-report.md
```

Second, commands should validate inputs early, which means checking required arguments, verifying file existence and validating argument formats. One of the reference's examples tests two positional arguments, `$1` and `$2`, using the `` !` `` bash syntax:

```markdown
Validate inputs: !`test -n "$1" -a -n "$2" && echo "OK" || echo "MISSING"`
```